A wine-cellar assistant needs one bottle's tasting note, but its request to open the cellar file returns years of entries in a single reply and crowds out the conversation at hand.

The assistant uses the Claude memory tool, whose `view` command reads files stored under `/memories`. The application runs that command, so the application decides how much text goes back in the `tool_result`. For large files, the handler can cap the number of characters that `view` returns, and Claude can page through the rest with `view_range`. The whole file stays reachable, one portion at a time.

This fits the purpose of memory, which is to read information on demand and keep the active context focused on the current task. The developer should also track file sizes and cap how large the cellar file may grow.